"It says we can't make it, but why?" Amina manages quality at a precision shop, and she has seen too many quote reviews end with a vague rejection that gives her nothing to investigate or discuss with the estimator.

The customer-inquiry-intake skill in the Claude for Manufacturing plugin addresses this in its manufacturability check, where a quote request is compared with the plant's materials, processes, size envelope, demonstrated tolerance capability and certifications. It tells Claude to report each violated constraint specifically, never as a general fail. The reason is usefulness. The skill contrasts two statements: "0.0005 in true position is below this plant's demonstrated capability on this process" is actionable, while "does not meet plant capability" is not. The first version gives Amina the requirement and the constraint that it violates.